**We're about to shortlist AI coding agents for a legacy modernization project. Is there a checklist of what to evaluate?**

Anthropic's Code Modernization Playbook gives five capabilities to assess when choosing an agentic coding solution, meaning an AI tool that carries out multi-step coding work itself. The five are deep codebase awareness, working with all of your existing tools, flexible deployment, security by design, and advanced features. Under that last heading the playbook groups memory systems, function capabilities and connections to other tools through open standards such as the Model Context Protocol (MCP). Anthropic's position in the playbook is that these capabilities determine whether a tool can handle the complexity of real-world legacy systems, so they make a reasonable frame for a shortlist.